Streaming or not streaming makes no difference to whether a Claude turn can be resumed on Amazon Bedrock's `bedrock-runtime`; the choice of API does. InvokeModel supports it in both modes, and Converse does not support it. Location matters as well, because AWS GovCloud is left out for Amazon Bedrock, including `bedrock-runtime`. The capability subject to these conditions is Resumable Messages, which has beta status on Bedrock.